**Briefing: Connecting a Client to the Zoom Remote MCP Server**

This briefing summarizes what the "APIs vs MCP Routing" guide in the partner-built Zoom plugin for Claude says about reaching Zoom over MCP (Model Context Protocol), the route that AI agents use to call Zoom tools.

**Transport.** Clients consume the Zoom remote MCP server over Streamable HTTP/SSE. Depending on how a client is set up, a local stdio mode may be available, but routing to remote Zoom MCP assumes the HTTP/SSE transport.

**Clients.** The guide names Claude and VS Code MCP-capable tooling among the typical supported clients.

**Endpoints.** The endpoint model is shared by instance or cluster. An integration should not assume that a dedicated endpoint is generated for each customer.

**Scope.** Zoom-hosted MCP follows a product-scoped server model, and access to it is OAuth-scoped and governed. Meetings, Team Chat and Whiteboard are examples of products to which a server surface can be scoped. When those surfaces are available, requests should be routed by product.

**Authentication and skill order.** The guide's Pattern B, "MCP-first AI tool workflows", has two steps. First, `zoom-oauth` covers the user OAuth token that the MCP server requires. Second, `zoom-mcp` handles semantic meeting search, summaries, recordings and transcripts, and tool invocation.

The plugin's README asks users to export bearer tokens for the Zoom surfaces they want Claude to use before working with the bundled MCP servers:

```bash
export ZOOM_MCP_ACCESS_TOKEN="your_zoom_user_oauth_access_token"
export ZOOM_DOCS_MCP_ACCESS_TOKEN="your_zoom_docs_mcp_access_token"
export ZOOM_WHITEBOARD_MCP_ACCESS_TOKEN="your_zoom_user_oauth_access_token"
```